Hiro manages a marketing team and has two recurring needs. Sometimes he has one specific question to answer, and at other times he simply wants an overview of what has been going on.

Anthropic's Enterprise Search plugin has two commands, one for each need. The `/search` command searches across all connected sources in one query. The `/digest` command generates a daily or weekly digest of activity across all sources. When typed, each command carries the plugin's name as a prefix, becoming `/enterprise-search:search` and `/enterprise-search:digest`.

For a pointed question, Hiro would type:

```
/enterprise-search:search decisions made in #product this week
```

For the overview of today's activity, he would run:

```
/enterprise-search:digest --daily
```

The first returns an answer to what he asked, while the second reports on activity over a period.